**Thinking is stable on every listed platform**

Thinking, Claude's ability to reason through a problem before replying, has stable status on each platform that offers it. Those platforms are the Claude API, Amazon Bedrock, Amazon Bedrock (bedrock-runtime), Claude Platform on AWS, Claude Models on Google Cloud (Anthropic managed), Claude Models on Google Cloud (Google managed) and Microsoft Foundry.